Suppose an admin wants nobody in the organization to use web fetch with the Messages API, whatever their code sends. From October 20, 2026, one organization-level setting did this: once an admin disabled web fetch, any Messages API request carrying the web fetch tool was rejected with HTTP status 400. That control was placed on the Claude Console's **Capabilities** page, found at platform.claude.com/settings/capabilities.